Filling in a vendor review sheet, security analyst Omar reaches the row that asks how a tool is secured. The tool in question would let his company's administrators manage mortgage staff accounts from Claude, and he wants the listing's own wording for his notes.

The plugin is nCino Mortgage Admin MCP, and its Claude marketplace listing gives this description: "Secured with OAuth 2.0 and PKCE, permission-aware, and fully audited." Omar can record three claims, each attributed to the listing. The first names OAuth 2.0 and PKCE as the means of securing the plugin. The second, permission-aware, matches the listing's statement that every action runs against the user's existing permissions. The third, fully audited, matches its statement that every action is written to the audit trail.